`How should Claude work in channels with guests` covers more than Slack guests: in Claude Tag, it also decides whether Claude answers in Slack Connect channels, the ones a workspace shares with another company. Its default, `Restrict`, keeps Claude Tag silent in those channels. Because one setting serves both purposes, a scope (Slack-wide, workspace or channel) that has been opened to guests with `Channel only` or `Full access` answers in its Slack Connect channels too.